Grace runs the OAuth server at an insurance broker. It expects incoming tokens addressed to `https://auth.example.com`, yet Claude's tokens arrive addressed to `https://auth.example.com/oauth2/token` and get rejected.

The cause lies in how the server was connected in Claude Tag's Federated agent access. For an authorization server, the identity token's `aud` (audience) claim takes one of two values:

- The server's issuer identifier, as entered when connecting it. This is an HTTPS URL on the token endpoint's host, such as `https://auth.example.com`.
- The token endpoint URL exactly as registered, such as `https://auth.example.com/oauth2/token`, when the issuer identifier was left empty.

Grace's symptom means the issuer identifier was left empty, so her server should expect the endpoint URL, set through its library's audience option. The audience names only the destination, so the server also checks the `sub` claim.